Errors block an on-chain wallet upload to Tres Finance, while warnings do not. A preview with any error sends the user back to fix and re-paste the wallet data. A preview with only existing-wallet warnings moves on to a request to type "yes", with a reminder that those wallets will be updated, and a fully valid preview also ends with a request to type "yes". This branching follows the preview in Step OC-5 of `tres-wallets-upload`, a skill of the TRES Finance plugin for Claude Code.